**Q: Do I need to re-explain our tone and credit wording to Claude Cowork after every incident?**

You don't. Tell Claude your own rules for the incident review once, such as your tone guide and your SLA-credit language (the wording you use for service-level agreement credits), and then save the work as a skill of your own. A prompt like this does it:

```
Make what we've done in this task so far into a skill called /incident-review.
```

Afterward, review the skill, and save it if Claude hasn't already. From then on, `/incident-review` in Claude Cowork runs with your standards.